Two blanks remain on the change-request form at a regional theater's ticketing office: "runtime required" and "command to run." The developer filling it in is upgrading the Anthropic Python SDK from 0.x to 1.x in a tool that drafts seating-change emails. He has already read through the code changes and assumes that the last two answers live somewhere else.

Both are in the guide he already has open. Alongside its list of breaking changes, the Python SDK's 0.x to 1.x migration guide states the new minimum Python version and gives the upgrade command. It is located at `https://github.com/anthropics/anthropic-sdk-python/blob/main/MIGRATION.md`.

He copies the minimum version into the first blank and compares it with the Python installed on the ticketing server. The upgrade command goes into the second blank exactly as the guide writes it.